**Worked example: a release checklist as a Claude Code artifact**

Suppose an engineer at a company with a Team account is preparing a release with Claude Code and wants a page that tracks the work. Claude Code artifacts, shareable web pages made from a session's work, are meant for this kind of output: release checklists are one of the uses Anthropic named, along with dashboards, system explainers and pull request walkthroughs.

**Eligibility.** When Anthropic announced the feature on June 18, 2026, it was a beta for Team and Enterprise organizations, so a Team account qualified. The engineer's admins manage access through an organization toggle and role-based scoping.

**Starting point.** The engineer works in the Claude Code CLI, the command-line interface. The desktop app was the other place from which artifacts were available in the beta.

**The page.** Claude Code captures the session as a checklist page. Any browser can open it, and it keeps updating as the session works through the release.

**Privacy.** By default the new checklist is private to the engineer, its author, as every Claude Code artifact is.

**Oversight.** Retention policies for artifacts are set by the organization's admins, who also have visibility through the Compliance API.